A garden-shed manufacturer's developer made an assembly walkthrough with Claude and wants to email customers a link to it. Coworkers can open what he shares, but he finds no way to publish it to outsiders.

The walkthrough is an artifact, and the company uses Claude Enterprise with customer-managed encryption keys (CMEK). Under CMEK, artifacts can be shared inside the organization but not publicly, so customers need the material delivered some other way.

The artifact's content is encrypted with the company's key, in conversations and in the **Artifacts** tab. That holds for Claude Design, Claude Slides, Claude Docs, Claude Data, Claude Motion, Claude Sheets, Claude Whiteboards and design systems, which are in beta. Anything he once made in the standalone Claude Design app at claude.ai/design, now retired, is different: that data might not be encrypted under the company's key.